Suppose a company serving Claude on Amazon Bedrock as an Enterprise Frontier Safeguards (EFS) platform takes on a customer who won't use EFS. Two things differ from the EFS case. First, the attestation is left out when the customer's profile is created. Second, each request identifies the customer with one value rather than two: the project ID is omitted, and the user profile ID, passed as `user_profile_id`, is all the platform sends.